**Two clients, one shell, different tracing behavior**

*Puzzled:* Two Anthropic Java SDK clients run in the same process with the same OpenTelemetry environment variables set. One follows those variables and the other acts as if they don't exist. Bug?

Compare how each one is constructed. In the Anthropic Java SDK, a client reads the OpenTelemetry environment variables only when it is built with `fromEnv()`. A client built without that call does not read them, whatever the process environment contains. The client that ignores your settings most likely lacks it. You can use the static shortcut or call it on the builder:

```java
var a = AnthropicOkHttpClient.fromEnv();
var b = AnthropicOkHttpClient.builder().fromEnv().build();
```